Looking for a mounted file at `/config.json` in a Claude Managed Agents (beta) sandbox is looking in the wrong place, even when the developer typed exactly that location. The file is at `/mnt/session/uploads/config.json`, because the given path is resolved relative to the session's uploads directory. The leading `/` should still be there, since the value is meant to be absolute. The field with this behavior is `mount_path`, shown here in a Python resource entry:

```python
{"type": "file", "file_id": "file_def456", "mount_path": "/config.json"}
```